**`"workflows": null` is not an off switch**

Inside a `multiagent_20261001` block, `"workflows": null` enables dynamic workflows for a Claude Managed Agents (beta) agent. A `null` on one setting means "reset to the default", and the default for `workflows` is on. Code that passes `None` in Python with the intention of disabling the feature therefore gets the opposite result.

```python
client.beta.agents.update(
    agent.id,
    multiagent={"type": "multiagent_20261001", "workflows": None},
)
```